**I'm new to this codebase. Which Python file in the riv2025 long-horizon agent demo actually kicks things off, and what do the others do?**

Start with `bedrock_entrypoint.py`. In Anthropic's archived Long-Horizon Coding Agent Demo (`anthropics/riv2025-long-horizon-coding-agent-demo`), it is the main orchestrator: it clones the repo and starts the agent. Next to it sits `claude_code.py`, the agent session manager, which wraps the Claude SDK. Supporting modules live in `src/`. There, `cloudwatch_metrics.py` handles the heartbeat and metrics, `github_integration.py` performs GitHub API operations, and `git_operations.py` contains the logic for committing and pushing. The repository is provided as-is for reference and receives no further updates, bug fixes or security patches.